Dmitri is about to start a hard debugging session in Claude Code. His saved settings already name a model for the advisor tool, but for this one session he wants a different one without editing his settings file.

The `--advisor <model>` flag turns on Claude Code's server-side advisor tool for the current session. It accepts one of the aliases `fable`, `opus` or `sonnet`, or a full model ID:

```bash
claude --advisor opus
```

For that session the flag takes precedence over the `advisorModel` setting, so his saved value stays as it is. Choosing `fable` works only if he has Fable access.

Dmitri should avoid building long-lived scripts around this flag. The advisor is deprecated and turns off starting in January 2027.